**Judging a company's financial health with a custom skill**

Suppose you have company financials in CSV, JSON or plain text and want Claude to work out ROE, P/E, Current Ratio and similar figures, read them against industry context, and return a formatted report. The Claude Cookbook shows how to package that kind of analysis as a custom skill, meaning specialized knowledge that you upload for Claude to apply. In its tutorial published October 15, 2025, the example covering those four capabilities is the Financial Ratio Calculator skill.